Vambe's customers saw 40-60% higher conversion rates with its Claude-powered platform than with their previous sales processes, according to the Claude Platform case study on the Chilean startup. That comparison covers both manual workflows and prior AI models. The same customers could also handle two to three times more customer volume without changing the size of their teams.